**`sources.environment_id` and `sources.guest_policy`**

`sources.environment_id` and `sources.guest_policy` are read-only blocks on `anthropic_beta_claude_tag_slack_workspace`, a resource of the Anthropic Terraform provider (public beta). The first reports which settings level supplies `environment_id`, the environment Claude's sessions run in. The second does the same for `guest_policy`, what Claude does in a channel while a Slack guest is in it. Both blocks hold an identical set of six read-only nested attributes:

```text
default
slack_channel
slack_default
slack_grid_channel
slack_parent_channel
slack_workspace
```